**Passing directories or files in MCP without a deprecated feature**

To pass directories or files in a Model Context Protocol (MCP) implementation, three routes avoid a deprecated feature: server configuration, resource URIs, and tool parameters. These are the migration path for Roots, which entered the Deprecated state in specification revision 2026-07-28 through SEP-2577. Existing implementations SHOULD make the switch before Roots becomes eligible for removal, which happens with the first revision released on or after 2027-07-28.